# Timeline: the four gates of Chain 1 in Claude for Manufacturing

Chain 1 is the numbered sequence in Anthropic's Claude for Manufacturing plugin through which a quote is priced and released. The quote-build skill, which produces the quote, describes four approval gates along it, each a point where the estimator acts.

- **Step 4, Gate 1.** The estimator sends the open questions.
- **Step 5, Gate 2.** The bid/no-bid decision is confirmed.
- **Step 8, Gate 3.** The design, the tolerance reading and the operation list are confirmed. In Chain 1 no line is priced until this gate is passed or an override is recorded, and a repeat part gets no exemption.
- **Step 11, Gate 4.** The estimator releases the quote. Claude drafts it and shows it with its cost basis, and a person sends it. Nothing is meant to reach a customer any other way. Each revision returns to this gate, because a second version of an approved quote is not pre-approved.
- **Closing step.** The Sales command-center page is produced. It reports commercial performance for the period and carries the intake record and the quote by reference, so that it reads from what was actually sent and not from a separate summary.

The plant's systems are left unchanged by this work. The quote-build skill writes nothing back to the ERP, and the quote is a document that the estimator files and sends. The command-center page is likewise an artifact that the user places.

Audience limits apply throughout. Rates are resolved according to `shared/secret-config.md` and shown only where its audience rule allows. The margin line belongs on the internal cost-basis sheet, and neither the customer-facing quote nor the customer-facing version of the command-center page carries one.